"Claude for Financial Services: Putting agents to work" devotes part of its agenda to what it takes to stand up an agent in a financial services environment. This on-demand Anthropic webinar names four subjects there: access, controls, oversight and deployment patterns. The patterns are ones that Anthropic says it has seen get a first agent into daily use fast.